A key file on your workstation doesn't reach a self-hosted Claude Managed Agents server in Kubernetes until a secret in the `cma-server` namespace holds it and the server chart names that secret. For agent identity tokens, the secret comes from this command:

```bash
kubectl -n cma-server create secret generic cma-agent-identity --from-file=agent-identity/signing-key.pem
```

Kubernetes deployments finish with the procedure for applying a settings file change, as do changes limited to settings or key files. The values file entry linking chart and secret is `server.agentIdentity.secretName`, with the value `cma-agent-identity`.